**`SDKSessionInfo` fields that can be `undefined`**

`SDKSessionInfo`, the TypeScript Agent SDK's metadata record for a past session, has several fields whose type allows `undefined`. Among them, `firstPrompt` is the first meaningful user prompt in the session, `gitBranch` is the git branch at the end of the session, and `cwd` is the session's working directory. `tag` is a user-set tag, the kind applied with `tagSession()`. `createdAt` is the creation time in milliseconds since epoch, taken from the first entry's timestamp.

```typescript
import { listSessions } from "@anthropic-ai/claude-agent-sdk";

for (const s of await listSessions({ limit: 10 })) {
  console.log(s.gitBranch ?? "no branch", s.tag ?? "no tag");
}
```